Holding keys down while double-clicking is supported by the computer toolset in the Claude Messages API. A single key such as `"ctrl"` or `"shift"` can be held, as can a combination such as `"ctrl+shift"`. The value is passed as a string, and it can be left out or set to null. It goes in the `text` field of `ComputerDoubleClickInput`. The example below omits `coordinate`, so the double-click happens at the current cursor position with both keys held.

```json
{ "text": "ctrl+shift" }
```